A radio station's playlist-notes generator will run unattended for the foreseeable future. Its developer has drafted a calendar reminder to replace secrets by hand and would rather find an arrangement in which AWS looks after the keys.

For Claude in Amazon Bedrock (`bedrock-mantle`), that arrangement is a Bedrock service role with AWS-managed keys. It is the recommended authentication path of the three available and gives the most secure, long-lived access.

Setup is split between two people. First, an AWS administrator provisions the Bedrock service role and grants developers this permission on the service role's ARN:

```
iam:PassRole
```

Second, the developer passes the role. When the generator calls the API, Bedrock assumes the service role on the developer's behalf. AWS explains how to associate the role with requests at `https://docs.aws.amazon.com/bedrock/latest/userguide/bedrock-mantle.html`.